The `send_message → wait_for_idle` loop is where both setup paths of the Managed Agents MCP server (TypeScript) quickstart end, together with the same relay-mode Project instructions. This holds for the stdio path used by Claude Desktop and Claude Code and for the HTTP path used by claude.ai. `send_message` and `wait_for_idle` are MCP tools; the README calls `wait_for_idle` the SSE to request/response shim.